An IT administrator gets a request from the growth team: they want an AI assistant connected to their Insider One account. His worry is simple. Could the assistant change records, or sidestep the access rules he already maintains?

The Insider One plugin listing in the Claude marketplace addresses both points. It describes Insider MCP, the connection behind the plugin, as a way for AI-powered clients to securely query Insider One CDP and APIs using natural language. According to the listing, that access is "controlled, read-only," so the connection is for reading data and not for writing it. The listing also says Insider MCP fully respects existing authentication, permission and governance models. These are the listing's own claims, and they match his two questions: read-only access covers changes to data, and the existing permission model covers who sees what.